A custom summary prompt tells the model what to keep when SDK-based context compaction condenses the conversation. In the Claude Agent Python SDK, `compaction_control` injects a summary prompt as a user turn once the token threshold is exceeded, and the resulting summary replaces the history. Because summaries compress or omit some details, the Claude Cookbook tutorial of November 24, 2025 recommends custom summary prompts to preserve critical information. The tutorial is about the SDK-based approach and recommends server-side compaction for Opus 4.6.